After downloading the output of a bulk content generation job, a script needs to sort entries into four groups: `expired`, `canceled`, `errored` and `succeeded`. Entries in the `errored` group come with extra information about the error, so the script can log it. The value to sort on is supplied for every request by the Message Batches API, in the field named `result`.